**Which statuses can a Claude Managed Agents session have, and how does it move between them?**

A session has four possible status values, and they follow this lifecycle:

```
rescheduling -> running <-> idle -> terminated
```

Most of the movement happens in the middle. An `idle` session switches to `running` when the agent receives a new event, and `running` means the agent is actively doing work. Once the work is done, the session returns to `idle`, and this back and forth can repeat.

The outer two values cover other situations. `rescheduling` means the session is (re)scheduling after a retryable error, ready for the orchestration system to pick up. `terminated` means the session has ended irreversibly and can no longer be used.